Teams that work through AWS, Google Cloud, or Microsoft can all reach Claude Opus 5.5. On AWS the options are Claude in Amazon Bedrock and Claude Platform on AWS. The Google option is Claude Models on Google Cloud (Google managed), and the Microsoft option is Claude in Microsoft Foundry. The model is also offered directly on the Claude API, where the research preview feature called fast mode supports Claude Opus 5.5.